**Q: I've written a fair bit of python-pptx. Am I right that skills from ppt-template-creator shouldn't type a bullet character in front of each line?**

That's right. The ppt-template-creator skill in Anthropic's anthropics/financial-services repository has a rule called "No manual bullets". Generated skills should use `paragraph.level` for hierarchy, because the slide master handles the formatting. The SKILL.md template says so directly: "Do NOT add manual bullet characters". In its convention, level 0 is a header and level 1 is a bullet. For a text frame `tf` and a `content` list of `(text, level)` tuples, the items after the first are added like this:

```python
for text, level in content[1:]:
    p = tf.add_paragraph()
    p.text = text
    p.level = level
```